Code that has to operate in several workspaces can run on a single Developer API key, the secret used to call the Claude API, but there is a condition attached. Each request made with that key must state which workspace it is for. The key gets its multi-workspace reach when you choose **Organization** for **Scope** in the Claude Console's **Create key** dialog, and the workspace is named per request in the `anthropic-workspace-id` header.